The `results` method under `client.messages.batches` in the Anthropic Python SDK takes a batch ID and returns entries to loop over. It is for use after the Message Batch, a set of Messages API requests submitted together, has been processed, which is indicated by `.processing_status == 'ended'`.

```python
import anthropic

client = anthropic.Anthropic()
batch_id = "batch_abc123"
result_stream = client.messages.batches.results(batch_id)
for entry in result_stream:
    if entry.result.type == "succeeded":
        print(entry.result.message.content)
```

The loop looks at `entry.result.type` first and prints `entry.result.message.content` only for entries marked `"succeeded"`.